**Stale rows and missed verdicts in a plugin inventory**

Two symptoms point to a security inventory that only looks at recently modified plugins. It keeps rows for plugins that vanished silently when a Git synchronization or account deletion took them out, and it shows old scan results because a late verdict did not move `updated_at`. The cure in a Claude Enterprise organization is to reread `reach` and `content_scan` for every plugin in each nightly run. With the Plugins API that means following `GET /v1/organizations/plugins?limit=100` page by page until `next_page` comes back `null`.